An agent that should work on the code at `https://github.com/org/repo` gets that repository through its session in Claude Managed Agents (beta). The session's `resources` array takes one entry giving the repository `url`, a `mount_path` like `/workspace/repo`, and a GitHub token under `authorization_token`. In the Anthropic PHP SDK, the `type` that identifies this kind of session resource is `github_repository`:

```php
resources: [
    [
        'type' => 'github_repository',
        'url' => 'https://github.com/org/repo',
        'mount_path' => '/workspace/repo',
        'authorization_token' => 'ghp_your_github_token',
    ],
],
```